For the office wall screen, an intern at a design agency is making a card for each of the agency's Claude environments, with a colored stripe, a few labels and dates. He had planned to keep the colors and labels in a file of his own.

The Claude API's Get Workspace endpoint (beta), `GET /v1/organizations/workspaces/{workspace_id}`, has fields for all of these in its example response:

```json
{
  "archived_at": "2024-11-01T23:59:27.427722Z",
  "created_at": "2024-10-30T23:58:27.427722Z",
  "display_color": "#6C5BB9",
  "tags": {
    "env": "prod",
    "team": "platform"
  }
}
```

In the example, `display_color` is a hex color code that suits the stripe. `tags` is an object of string key-value pairs, so he loops over keys and values to draw labels such as "env: prod". `created_at` and `archived_at` are timestamps, which he parses and formats as dates.